The Claude Customer Support Agent quickstart supports multiple Claude models, and the `models` array in `ChatArea.tsx` defines which ones are available. The array has the type `Model[]`, and the README shows it with two entries:

```typescript
const models: Model[] = [
  { id: "claude-haiku-4-5-20251001", name: "Claude Haiku 4.5" },
  { id: "claude-sonnet-4-6", name: "Claude Sonnet 4.6" },
  // Add more models as needed
];
```

Further models can be added to the list as needed.